Despite the word "Agent" in its name, `BetaManagedAgentsAgentParams` belongs to `com.anthropic.models.beta.sessions` in the Java SDK, next to `SessionCreateParams`. It is the agent reference passed when a Claude Managed Agents (beta) session is created. Three similarly named classes come from `com.anthropic.models.beta.agents` instead: `AgentCreateParams`, `BetaManagedAgentsAgentToolset20260401Params` and `BetaManagedAgentsAgentToolsetDefaultConfigParams`.

```java
import com.anthropic.models.beta.agents.AgentCreateParams;
import com.anthropic.models.beta.agents.BetaManagedAgentsAgentToolset20260401Params;
import com.anthropic.models.beta.agents.BetaManagedAgentsAgentToolsetDefaultConfigParams;
import com.anthropic.models.beta.sessions.BetaManagedAgentsAgentParams;
import com.anthropic.models.beta.sessions.SessionCreateParams;
```